Sending a commerce agent's model calls through your own gateway, or to Microsoft Foundry, Amazon Bedrock, or Claude Models on Google Cloud (Google managed), points to two of the three implementations in the open-source Claude for commerce blueprint: the one on the Messages API and the one on the Claude Agent SDK. Both of these also work against the Claude API. The third implementation, built on Claude Managed Agents, has the Claude API as its platform. A retailer whose shopping agent must call Claude on Amazon Bedrock would therefore fork the Messages API or Agent SDK version.